Slashes in a Zoom meeting UUID need special handling when requesting the list of participants. If the UUID includes `/` or `//`, it has to be encoded twice, as the Zoom plugin's "Usage Reporting & Analytics" guide does:

```javascript
encodeURIComponent(encodeURIComponent(meetingId))
```

The guide's code passes an identifier without a slash through unchanged. Either kind of identifier, UUID or meeting ID, can fill the `{meetingId}` slot of the participant report endpoint, which is `GET https://api.zoom.us/v2/report/meetings/{meetingId}/participants`.